The founder of a survey-analysis tool is estimating next quarter's costs. His sheet has two numbers for Claude Haiku 4.5, $1 per million input tokens and $5 per million output tokens. A colleague points out that overnight bulk jobs and a long, repeated instruction block may be billed at other rates.

The Pricing page of the Claude Platform documentation, https://platform.claude.com/docs/en/about-claude/pricing, carries the full price list for Claude models, including Batch API discounts and prompt caching rates.

For Claude Haiku 4.5, per million tokens:

- Batch API: 50% off input and output
- 5-minute cache write: $1.25
- 1-hour cache write: $2
- Cache read: $0.10

If he adds other models to the sheet, he should look up each one. A cache read costs 10% of the base input price on Claude Haiku 4.5, but 5% on Claude Sonnet 5.6 and 2.5% on Claude Fable 5.2.